**I have a telemetry destination and want to attach one more workspace to it. I assumed I'd call `update` on the destination, but is there a dedicated call in the Rust SDK?**

There is. In the Anthropic Rust SDK, call the beta method `client.beta().organization().telemetry_destinations().workspaces().add(WorkspaceAddParams)`. It sends `POST /v1/organizations/telemetry_destinations/{destination_id}/workspaces/{workspace_id}`, so the path carries both the destination ID and the workspace ID. Awaiting it returns a `BetaTelemetryDestinationWorkspace`.

To detach the workspace later, call `remove(WorkspaceRemoveParams)` on the same `workspaces()` sub-resource. That method sends `DELETE` to the identical path and returns a different type, `BetaDeletedTelemetryDestinationWorkspace`.